A subscriber to a meal-planning app writes in: "I was charged twice for my subscription this month." Priya, who works the support inbox, needs a first reply before she knows whether the fix is simple. The `/ticket-triage` skill in Anthropic's customer-support plugin (repository anthropics/knowledge-work-plugins) includes a billing initial-response template for this moment:

```
I understand billing issues need prompt attention. Let me
look into this for you.

[If straightforward: resolution details]
[If complex: "I'm reviewing your account now and will have
an answer for you within [timeframe]."]
```

The opening acknowledges that billing problems need prompt attention. The reply then branches. If the double charge is straightforward, Priya fills in the resolution details. If it is complex, she says the account is under review and replaces `[timeframe]` with the period in which the customer will get an answer.